**The `email` scope is enabled on our app's Permissions tab, so how can a Claude sign-in refresh asking for it return `invalid_scope`?**

Being allowed for the app isn't enough on a refresh. In signing in with Claude (beta), `invalid_scope` has two causes.

One is that the scope isn't allowed for your app. The token endpoint or the PAR (pushed authorization request) endpoint returns this, and you fix it by turning the scope on from the **Permissions** tab or by not requesting it.

The other is a refresh that asks for a scope the person never approved, which fits your case if they signed in without `email`. Send only approved scopes, or leave out `scope`. Omitting it returns every approved scope that's still on for your app.